**Q: Campaign messaging in the campaign-plan skill: what are the parts?**

There are four in the campaign-plan skill of Anthropic's marketing plugin, which generates campaign briefs. The core message is one sentence capturing what you want the audience to think, feel or do. Next come 3-4 supporting messages that provide evidence, address objections or elaborate on benefits. Each supporting message gets proof points, meaning data, case studies, testimonials or third-party validation. The last part is differentiation, which states what makes your offering different from the alternatives. The skill counts doing nothing as one of those alternatives.